**Letting several kinds of agent run without one shared network rule**

A platform engineer at a logistics firm already runs one kind of agent in a sandbox. A second kind is coming, and it needs different websites. She wants limits that a person sets and a machine enforces.

The openshell-policy reference in the anthropics/claude-quickstarts repository (`managed-agents/self-hosted-sandboxes/openshell-policy`) addresses this. It runs Claude Managed Agents sessions with each session's tools in an NVIDIA OpenShell sandbox, and it has four goals:

1. A person decides the most access each kind of agent may ever have, called its ceiling.
2. No sandbox runs a policy that OpenShell's prover has not proved inside that ceiling.
3. Inside the ceiling, a kind of agent starts with what its sessions were seen to use, worked out in staging and merged by a person.
4. Every step is recorded.